**Bringing agent, environment and files together**

Once a coordinator agent exists, an environment has been created and the files have been uploaded, one step joins them so that a multiagent team can run. The coordinator is identified by both its ID and its version, while the specialists are already listed in its `multiagent` roster. In Claude Managed Agents, which is in beta under `managed-agents-2026-04-01`, the joined result is a session, and the Python SDK method that opens it is `client.beta.sessions.create`.

```python
BETAS = ["managed-agents-2026-04-01"]
agent_ref = {"type": "agent", "id": coordinator.id, "version": coordinator.version}

session = client.beta.sessions.create(
    agent=agent_ref,
    environment_id=env.id,
    resources=resources,
    title="Proposal: Meridian Health",
    betas=BETAS,
)
print(f"Session {session.id} ready with {len(resources)} files mounted")
```